**Two surprises in our project chargeback: Research and Claude Code**

*One manager says her Research costs are only partly charged to her project. An engineer's Claude Code usage, run on his own computer for a teammate's private project, seems to have no project. Bugs?*

Both match expected behavior in a Usage and Cost Analytics API report grouped by project and project tag (beta, header `analytics-usage-cost-2026-08-24`).

A claude.ai Research run is split: part of its cost goes to rows with no project ID, and the chat's own messages still count under its project.

Some Claude Code or Cowork usage on a person's own computer also gets no project ID when it's for a project that they can't open. That project might be another person's private project, deleted, or outside your organization.